`--from-env-file=/dev/stdin` is the flag used to create the server's Secrets when installing self-hosted Claude Managed Agents on Kubernetes. It makes `kubectl -n cma-server create secret generic <name>` read key-value lines from a heredoc. The install also applies two pod security labels to each of its namespaces, `cma-server` and `cma`. For the server's namespace:

```bash
kubectl create namespace cma-server
kubectl label namespace cma-server pod-security.kubernetes.io/enforce=restricted pod-security.kubernetes.io/enforce-version=latest
kubectl -n cma-server create secret generic cma-server-db --from-env-file=/dev/stdin <<EOF
PGPASSWORD=$PG_PASSWORD
EOF
```